While walking between lab benches, a chemistry teacher has only a few seconds to glance at his plan. He wants the wrong ideas to listen for, and what to say at a student's desk, in one visible spot.

The science teacher plan in Anthropic's `k12-lesson-differentiation` skill puts them directly after the tier table in each tiered activity phase. It calls for one `callout` block in note style holding two things: the misconception watch and the conferring move, meaning what the teacher does when checking in with students. The callout gives one sentence per tier that needs one, with at most two sentences per level.

The skill also states where these items may not go: they are never to be buried inside the cells of the Below / At / Above table or inside a paragraph.